Before sending and streaming session events with a given model, check its ID against those supported in Claude Managed Agents (beta). Two IDs carry a date: `claude-haiku-4-5-20251001` and `claude-opus-4-5-20251101`. The other version 4 IDs are `claude-sonnet-4-6`, `claude-opus-4-6`, `claude-opus-4-7` and `claude-opus-4-8`. One is a preview, `claude-mythos-preview`. Version 5 IDs are `claude-haiku-5-5`; `claude-sonnet-5`, `claude-sonnet-5-5` and `claude-sonnet-5-6`; `claude-opus-5`, `claude-opus-5-5` and `claude-opus-5-6`; `claude-mythos-5`, `claude-mythos-5-1` and `claude-mythos-5-2`; and `claude-fable-5`, `claude-fable-5-1` and `claude-fable-5-2`. These twenty IDs are the supported models of the session event stream.